A scientist's existing access sets the limit on what the Claude Science agent can see in a connected system, because connectors sign in as the end user and honor project- and folder-level entitlements. Integration with an electronic lab notebook or internal services happens in two ways. Internal APIs can be wrapped by skills, and any MCP (Model Context Protocol) server can connect, whether it is Benchling, a ticketing system, a data warehouse, or an internal LIMS. Anthropic describes Claude Science as MCP-native.